`allowed_domains` and `blocked_domains` are the fields that apply web domain restrictions in Claude's Messages API. They are set on the `web_search` or `web_fetch` tool in the request itself. With `allowed_domains`, the tool can reach only the listed hosts. With `blocked_domains`, the tool can never reach the listed hosts. The feature's status in the Messages API is Available.